**Why would `$listed->data[0]->id` come up without an ID? I use it in PHP to find the repo on my Claude Managed Agents session, which also has a memory store attached.**

Index 0 only works when the first entry is the repository. `$client->beta->sessions->resources->list($session->id)` in the Anthropic PHP SDK returns the session's resources in its `data` array, and entries of type `memory_store` have no id. If one of those comes first, `$listed->data[0]` is not your repository. Loop over the array, skip the memory stores, and look at each remaining entry's type:

```php
$listed = $client->beta->sessions->resources->list($session->id);
foreach ($listed->data as $entry) {
    if ($entry->type === 'memory_store') continue; // has no id
    echo "{$entry->id} {$entry->type}\n";
}
```

Take the ID from the repository's entry. You need it for calls such as rotating the repository's authorization token.